**One of our admins gets credentials submitted through a setup link in claude.ai. Can I follow those approvals in the Activity Feed?**

Yes. A person can submit a Claude Tag credential for approval through a setup link in claude.ai, and that flow also records three event types:

| Step | Activity Feed event |
| --- | --- |
| The credential is submitted | `ccr_agent_proxy_provisioning_link_submitted` |
| It is approved | `ccr_agent_proxy_provisioning_link_enabled` |
| It is rejected | `ccr_agent_proxy_provisioning_credential_rejected` |

Watch the naming when you write filters: approval ends in `link_enabled`, and rejection uses `credential_rejected`. The feed records changes only while the Compliance API is on for your organization. The related Claude Tag API is a beta available to Claude Enterprise organizations only.